The anthropics/financial-services repository, Anthropic's Claude for Financial Services collection, is entirely file-based. Its agents, skills, slash commands, data connectors and managed-agent wrappers all exist as files, and the README describes the format as "markdown and JSON, no build step." The connector configuration, for instance, is the JSON file `plugins/vertical-plugins/financial-analysis/.mcp.json`, while an agent's scope is set in the markdown file `agents/<slug>.md`.